The `bar-prep-questions` skill in the law-student plugin of Anthropic's claude-for-legal repository sets three rules for the questions Claude generates. They must be scoped to subjects tested on the student's own exam. They are weighted toward the student's weak subjects. In a mixed session, one that combines Uniform Bar Exam (UBE) or majority rules with state rules, each question carries a label naming its rule body, such as `[UBE/majority]`, `[CA-specific]` or `[NY-specific]`.